Mei is building a staff portal for a community college. She wants two buttons beside each Zoom chat channel on the page, one to enter the conversation and one to step out of it.

The Zoom Team Chat API offers both actions on a single path that ends in `me`. The Team Chat reference in the Zoom plugin from anthropics/knowledge-work-plugins lists them under the Chat Channels tag:

```
POST   /chat/channels/{channelId}/members/me
DELETE /chat/channels/{channelId}/members/me
```

POST joins a channel, and its operation ID is `joinChannel`. DELETE leaves a channel, and its operation ID is `leaveChannel`. The only placeholder in the path is `{channelId}`, so Mei wires the first button to POST and the second to DELETE, with the paths appended to the base URL `https://api.zoom.us/v2`.